Growth manager Aiko asks her admin, Ben, to let Claude pull product numbers from Amplitude in Slack. Ben has created an Amplitude account for Claude and would prefer to log in with it than to handle a key.

Claude Tag supports both for a service that offers a sign-in as well as a key, such as Amplitude. After Ben picks the service in the **Add a connector** dialog, it shows **How Claude authenticates**. **Paste an API key** is already selected. He can leave it, or select the sign-in option, here **Sign in to Amplitude as Claude**, and then click **Continue to** followed by the service name.

With the sign-in option chosen, he clicks the form's sign-in button, **Sign in with Amplitude**, and signs in with the account made for Claude. His personal login is the wrong choice, because anyone in a channel where the connector applies can use it through Claude.